Five Heavy-category requests per second and 15,000 per day on Pro, or ten per second and 30,000 per day on Business+ (Business, Education, Enterprise and Partners), are the Heavy limits for the Zoom Contact Center API, and Resource-Intensive APIs count against the same daily figure. Lighter categories run faster: Medium permits 10 per second on Pro and 20 on Business+, and Light permits 20 and 40. The numbers appear in "Rate Limiting Strategy", a page of the Zoom plugin in Anthropic's knowledge-work-plugins repository.